**Worked Example: A Business Trip with the Claude Android App**

Anthropic pitched the Claude Android app, announced July 16, 2024, as something to use "for work or for fun." This walk-through arranges Anthropic's own example uses into one imagined trip. At launch, the app gave Android users access to Claude 3.5 Sonnet, which Anthropic described at the time as its most powerful model.

**At the airport.** While waiting for a flight, the traveler composes a speech with Claude's help.

**On the road.** A contract needs review. Analyzing contracts while traveling is one of the two examples Anthropic gave for advanced reasoning, its label for Claude's help with complex problems.

**Before a meeting.** The traveler asks Claude to help conduct market research as preparation. This is Anthropic's second example of advanced reasoning.

**Between meetings.** A gap in the schedule goes to drafting a business proposal in the app.

**At dinner.** The menu is in another language, so the traveler has Claude translate it. Translating menus while traveling was another use Anthropic suggested.

**While shopping.** The traveler brainstorms gift ideas with Claude.

Each stop comes from Anthropic's announcement. The speech, the proposal, the menu and the gift ideas are the four uses offered under the work-or-fun framing, while the contract and the market research illustrate advanced reasoning.